**`allowDangerouslySkipPermissions` in plan mode**

`allowDangerouslySkipPermissions` took on a narrower role in version 0.3.269 of the TypeScript Claude Agent SDK. From that release, the flag only enables switching to the `bypassPermissions` permission mode later. Plan mode was changed to route writes through the `canUseTool` permission callback even in sessions where the flag is set.